`microsoftAuthBroker` is a key for third-party (3P) deployments that Claude Desktop v1.19367.0 (2026-07-07) added. Setting it to `disabled` forces Microsoft 365 sign-in to happen in the browser. With that value, sign-in does not go through the native broker, which is Company Portal or the Windows account broker.